**Prefix entries in Claude Code's `availableModels`**

An `availableModels` entry such as `claude-opus-5` permits more than the version it names. It also permits later releases that extend it, such as Opus 5.5, as soon as Claude Code supports them. Admins who want to hold such a release back have two managed settings, `deniedModels` and `availableModelsMatch`, both of which require Claude Code v2.1.283 or later.

```json
{
  "availableModels": ["claude-opus-5"]
}
```